**Q: A teammate thinks `resource_arn` on the `anthropic_beta_bedrock_memory_stores` items points to an IAM role. I believe it identifies the store itself and stays fixed. Am I remembering correctly?**

You are. In this data source from the Anthropic Terraform provider, which lists memory stores in a read-only `items` attribute, an item's `resource_arn` is the ARN of the memory store itself and not of an IAM role. The value never changes. One condition matters when you write configuration against it: `resource_arn` is null for a store that was created without an ARN, so some entries in `items` may have no value there. An expression that reads the attribute should allow for that null.